**A fourteen-model list without Mythos**

Fourteen models, none from the Claude Mythos family, are listed on Claude Platform on AWS for summarizing history while turns continue. They are Claude Fable 5.2, Fable 5.1, Fable 5, Opus 5.6, Opus 5.5, Opus 5, Opus 4.8, Opus 4.7, Opus 4.6, Sonnet 5.6, Sonnet 5.5, Sonnet 5, Sonnet 4.6, and Haiku 5.5. A developer on that platform picks one of them and adds the `compact-2026-09-04` beta to use background compaction, a Messages API beta also called async compaction.